**Q: Where do a Claude Code plugin's hooks go? And I believe they get added to the user's own hooks instead of replacing them. True?**

True. The hook-development skill in Anthropic's plugin-dev toolkit states that plugin hooks merge with the user's hooks and run in parallel. A plugin defines them in `hooks/hooks.json`. Each event, such as PreToolUse, Stop, or SessionStart, lists entries that contain a `matcher` and a `hooks` array:

```json
{
  "hooks": {
    "PreToolUse": [
      {
        "matcher": "Write|Edit",
        "hooks": [
          {
            "type": "prompt",
            "prompt": "Validate file write safety"
          }
        ]
      }
    ]
  }
}
```

The outer `hooks` field is the wrapper that the skill requires for the plugin format, and the events go inside it.